As its season got busy, a youth soccer league's registration service added more machines to the Docker Compose install of its Claude Enterprise MCP tunnel. A volunteer developer has terminals open to all of them and wonders where to look up the certificate authority (CA) in use.

The answer is the first host. When a Docker Compose install has added hosts, the CA fingerprint command runs there, in the deployment directory:

```bash
sudo cat data/ca.crt | openssl x509 -noout -fingerprint -sha256 | cut -d= -f2 | tr -d : | tr A-F a-f
```

It prints 64 hexadecimal characters that point to one CA under **Certificates** on the tunnel's page, which you should know before asking an Owner or Primary Owner to revoke a CA. This command is for release 3.0.0 or later without your own server certificate; on earlier releases, ask your Anthropic account team and revoke no certificate until then.